A freelance developer works for three clients, each with its own automated test results. She opens a fresh chat and asks about yesterday's failures without saying which client she means.

The testdino-runs skill, from the TestDino plugin in anthropics/claude-plugins-community, covers this case. It tells Claude to call TestDino's `health` tool at the start of a session when the project is still ambiguous, and its preferred flow begins with calling `health` if `projectId` is not known. According to the plugin's README, a `health` check returns the user's identity, the connector scope, and the `projectId` values that can be used in follow-up prompts.

She can also request the check directly with the README's prompt:

```text
Use the TestDino connector. Call health and tell me which projects I have access to.
```

Once the project is settled, the flow moves on to `list_testruns`.